**Why session-based MCP state rarely resumed**

Consistent resumption across clients comes from keeping the state identifier inside the saved chat transcript, which is where explicit state handles returned by MCP tools live. Session-based state worked differently: the client had to store a value separately and send it again out of band, a step that almost no clients took according to SEP-2567 (created 2026-03-11). The value in question is the `Mcp-Session-Id` header, which that Model Context Protocol proposal eliminates along with sessions.